Section 8 (Termination) of the GNU GPL v3.0 forbids propagating or modifying a covered work except as the License expressly provides. Any other attempt is void and automatically terminates the licensee's rights, including any patent licenses granted under the third paragraph of section 11. If the licensee ceases all violation, the license from a particular copyright holder is reinstated provisionally, unless and until that holder explicitly and finally terminates it. It is reinstated permanently if the holder fails to give notice of the violation by some reasonable means prior to 60 days after the cessation. The anthropics/skills repository reproduces this text for FFmpeg 7.0.2.